Members of an online book club switch their cameras on and off throughout the evening. The hobbyist who built the club's site wants each person's picture to appear when they turn the camera on and disappear when they turn it off.

In the Zoom Video SDK for Web, the event `peer-video-state-change` reports these changes. Its payload contains `action` and `userId`. The Zoom plugin's rendering guide, in Anthropic's `knowledge-work-plugins` repository, handles both actions:

```javascript
client.on('peer-video-state-change', async (payload) => {
  const { action, userId } = payload;

  if (action === 'Start') {
    const element = await stream.attachVideo(userId, VideoQuality.Video_360P);
    const container = document.getElementById(`video-${userId}`);
    if (container) {
      container.appendChild(element);
    }
  } else if (action === 'Stop') {
    await stream.detachVideo(userId);
    const container = document.getElementById(`video-${userId}`);
    if (container) {
      container.innerHTML = '';
    }
  }
});
```

On `'Start'`, the video is attached and appended to that member's container. On `'Stop'`, it is detached and the container is cleared to clean up the DOM.